**Where the lists of rules, hooks and settings files went**

Starting Claude Code in a folder once brought up lists of that folder's rules, hooks and settings files before the user trusted it. Version 2.1.353 (December 18, 2026) took those lists out. What remained was the name of the folder or repository, a single warning and a link to the docs. The screen that changed was the folder trust dialog shown at launch.